The Clinical Trial Forecast style guide, part of a skill in Anthropic's anthropics/life-sciences repository, lists six steps in deriving a forecast trial's effect from earlier data. Each is used where it applies:

- The observed phase 2 delta and its sampling error.
- The selection (winner's-curse) correction.
- Phase 2 to phase 3 retention or attenuation, with its calibration on precedent pairs.
- The design-change penalties.
- The translation to a second co-primary endpoint.
- The reference arm for a head-to-head comparison.